During an outage, an on-call engineer named Farah has Claude Code digging through what went wrong. The sequence of events scrolls past as terminal text, which is hard to take in at a glance, and her manager keeps asking for something readable. She has been pasting fragments into a document.

An Artifact is the better fit. In Claude Code, an Artifact publishes session output as a private, interactive web page. It is intended for output you want to see or share visually rather than read as terminal text, and both apply here: Farah wants a clearer view, and she wants something to show her manager. Her case matches a typical example, an incident timeline that updates as Claude investigates, so the page reflects new findings while the session's work continues.